**Preparing a research preview MCP tunnel for migration in Claude Enterprise**

An MCP tunnel created in claude.ai during the research preview keeps working, so an administrator can prepare the move before changing anything. Four checks come first: access, the Tunnels API key, the IP allowlist, and the Beta token.

*Access.* Research preview access doesn't carry over. Open the tunnel's page in **Organization settings > Tunnels**. A **Beta** badge or a **Beta token** means that the organization has access to MCP tunnels. With neither on the page, ask the Anthropic account team for access.

*Tunnels API key.* If the install used this key, an Owner (either an Owner or the Primary Owner) should revoke it before the migration begins, and again after every later use of such a key. The control is **Manage keys**, under **Tunnels API** in **Organization settings > Tunnels**. Revocation matters because Helm writes the key into its release history Secrets, where it can be recovered from the cluster for as long as it remains unrevoked.

*IP allowlist.* The organization's IP allowlist covers connect tokens, so any install that uses a connect token needs an entry. A research preview tunnel's token isn't restricted by the allowlist, so the fact that the old install works says nothing about whether an entry exists.

*Beta token.* When the tunnel runs release 3.0.0 or later, leave the Beta token alone during an upgrade. Rotating it disconnects the tunnel clients that use it.

After these checks, the banner or token on the tunnel's page determines which migration path applies.